Whether the call streams decides how you parse a `WithRawResponse` result in the Anthropic C# SDK. That prefix exposes the status code, headers and raw body of a Claude API response, and parsing remains available afterward. A streaming call yields an `IAsyncEnumerable` that you consume with `await foreach`, and the method for it is `Enumerate()`:

```csharp
var response = await client.WithRawResponse.Messages.CreateStreaming(parameters);
await foreach (var item in response.Enumerate())
{
    Console.WriteLine(item);
}
```

A non-streaming call yields one object, a `Message` in this case, through `Deserialize()`:

```csharp
var response = await client.WithRawResponse.Messages.Create(parameters);
Message message = await response.Deserialize();
```

In both, `client` is an `AnthropicClient` and `parameters` describes the request.